Read-only mode in Claude Tag stops most changes made outside Terraform, in claude.ai or Slack, while the Anthropic Terraform provider keeps working because the mode doesn't block it. An organization owner is the person who turns it on. It stops most outside changes, not all of them. The Claude Tag API is in beta and is available only to Claude Enterprise organizations.